Applications that send images face two changes between Claude Opus 4.6 or earlier and Claude Fable 5.2: higher resolution with a higher token cost to budget for, and coordinate-rescaling code to update. Text shifts as well, since identical wording can count as more tokens. Count the prompts again, then adjust the settings that depend on those counts, namely any compaction triggers and `max_tokens` (`maxTokens` in Java and PHP, `MaxTokens` in C# and Go).